**Before Claude, how did Brian Impact Foundation find fellowship candidates?**

It depended on recommendations. Prior to selecting Anthropic for foundation models, Brian Impact Foundation relied on members of its expert network to recommend candidates for its fellowships. Anthropic's customer case study says the team was aware of the weakness in this approach: it knew it was potentially missing innovators who could benefit from the foundation's support. The obstacle was capacity, since the team simply didn't have the time or resources to broaden its search.